Entering a session, looking it up afterwards and getting out of it are all handled by the top-level object in the Zoom Video SDK for Windows. Joining yields a session object of type `IZoomVideoSDKSession*`, and the call for it is `joinSession(context)`. Code that needs the current session can ask for it with `getSessionInfo()`. To leave the session or end it, an application calls `leaveSession(end)`, whose result is a `ZoomVideoSDKErrors` value and not a session pointer. The Zoom plugin's Windows API reference lists all three on `IZoomVideoSDK`.

```
joinSession(context) → IZoomVideoSDKSession*
getSessionInfo()     → IZoomVideoSDKSession*
leaveSession(end)    → ZoomVideoSDKErrors
```